**`display` defaults and the limits that come with thinking**

`display` is the Claude API setting that concerns how Claude's thinking, its reasoning before an answer, is shown. The display of thinking has defaults, and a request that uses thinking is also subject to limits that come with the feature. The display choice doesn't change cost: the bill is the same for every `display` value, and hiding the text doesn't lower it. For capping a request, `max_tokens` is a hard limit covering thinking and text together.